**`params.system("...")` takes my string fine, but where would a cache marker go? This is Claude's Rust SDK.**

The marker goes on a text block, so turn the string into one. Prompt caching in the Claude API Rust SDK (the beta `anthropic` crate) lets you set an explicit breakpoint by calling `cache_control` on a `TextBlockParam`. The `system` setter then receives an array holding that block.

```rust
use anthropic::types::messages::{CacheControl, TextBlockParam};

let system = TextBlockParam::new(long_system_prompt).cache_control(CacheControl::ephemeral());
let message = client.messages().create(params.system([system])).await?;
```

In this snippet, `long_system_prompt` is your prompt text, `params` is a `MessageCreateParams`, and `client` comes from `Client::from_env()`. Note the brackets in `system([system])`. Both `CacheControl` and `TextBlockParam` are imported from `anthropic::types::messages`.